`verifyZoomWebhookSignature(req)` is the signature-checking function in the Team Chat webhook guide of the partner-built Zoom plugin, in Anthropic's knowledge-work-plugins repository. The guide's first best practice, "Always Verify Signatures", says a webhook route should call it before any event is handled, and it labels a route that skips the call as vulnerable to fake webhooks.

```javascript
// ✅ GOOD
app.post('/webhook', (req, res) => {
  verifyZoomWebhookSignature(req);
  // ... handle event
});

// ❌ BAD
app.post('/webhook', (req, res) => {
  // No verification - vulnerable to fake webhooks!
});
```